The operations manager of an event-catering business lists three wishes for her AI agents: act when a client pays or moves a date on the calendar, keep working at night when the office is empty, and pay attention only to email from the main venue rather than the whole inbox.

All three are cases that MCP Events, an official Model Context Protocol (MCP) extension in Beta, is a good fit for. The first is reacting to upstream activity, which includes new messages, repository pushes, payments, incidents and calendar changes. The second is unattended agents: background agents that run with no user present and need to be woken by something happening. The third is filtered streams, where subscription arguments narrow a large stream, as in "email from this sender" or "P1 incidents for service X". Her developer subscribes with event names and arguments on servers that support the extension.